When the environment variables in a Claude for Government device's managed settings (the `env` block) fail to reach Claude Code, the remedy is to check what was deployed against the sample managed settings and then restart Claude Code. The sample's `env` block sets `CLAUDE_CODE_DISABLE_NONESSENTIAL_TRAFFIC` to `"1"`, which should leave auto-updates disabled. On standard-installer and npm installs, the failure therefore appears before sign-in as auto-updates listed as enabled in the terminal output of `claude doctor`. Claude Code is an early access offering in Claude for Government.